**Q: I've been running Claude Code for a while, but I'm never sure when to split work across several agents or sessions. What does Anthropic's advanced workshop teach about that?**

The "Agent orchestration" topic of Anthropic's "Claude Code: Advanced" workshop covers four techniques: subagents, custom agents, parallel sessions with git worktrees, and loops for long-running work. It also addresses your uncertainty directly, since Anthropic lists "the judgment for when to reach for which" as part of the topic. Orchestration is one of the two skills that Anthropic says distinguish power users from casual ones; the other is engineering the context Claude works with.